A deputy counsel finishing a plugin setup wants to know which result deserves her closest check. For the cold-start-interview skill of the product-legal plugin in Anthropic's claude-for-legal repository, it is the risk calibration table, which the skill calls its key output and shows for confirmation. Built from her past launch reviews, it has four columns: Issue seen, How often, Typical call and Example. The skill's sample rows are illustrative only:

```markdown
| Issue seen | How often | Typical call | Example |
|---|---|---|---|
| New data collection | 8/10 | PIA required, rarely blocks | "Analytics event added — PIA done, shipped" |
| Third-party integration | 6/10 | DPA check, rarely blocks | "Stripe webhook — existing DPA covers it" |
| Comparative marketing claim | 3/10 | Substantiation required | "'Fastest' claim blocked until benchmarks" |
| Children's data | 1/10 | **Blocked pending full review** | "School district pilot — COPPA review first" |
```

Her own table will reflect what actually blocked or shipped at her company, and the plugin's other skills read from it.